When an MCP receiver, the side executing a task, hits an internal fault while handling a task request, it reports a protocol error. SEP-1686 (Tasks, created 2025-10-20), which documents the experimental tasks feature of the `2025-11-25` Model Context Protocol specification, recommends at SHOULD level that protocol error messages be informative and explain what caused the problem. The code itself is a MUST-level requirement: internal faults are returned as the standard JSON-RPC error `-32603`, named Internal error.